The Grafana Cloud plugin for Claude includes tools for alerting in the tool list of its Claude marketplace listing. Two of them share a prefix: `alerting_manage_rules` and `alerting_manage_routing`. A third, `get_alert_group`, is named for retrieving an alert group. The listing counts acting on alerts among the things Claude can do once connected to a Grafana Cloud stack.